A Claude API workload with no HIPAA requirement might still receive `400` errors if it runs in an organization that is HIPAA enabled. The remedy is to place that workload in its own, separate organization. The cause is the scope of enforcement: HIPAA readiness applies to the organization as a whole, so it reaches every workload inside it.